To find what a business actually paid through Gusto in the month being closed, Claude is directed to gather totals for employees and for contractors. Employee figures (`gross_pay`, `employer_taxes`, `employee_taxes`, `net_pay`) are read from the `totals` of each payroll returned by `list_payrolls` with `include=totals`, filtered to a `check_date` in the target month. Contractor figures, `total.wages` and `total.reimbursements`, come from `list_contractor_payments` with `group_by_date=true` for those same dates. Because only US contractors are counted, a footnote in the exported close packet has to say so. The procedure is in Step 5a of Anthropic's month-end-prep skill (Small Business plugin).